**Q: I keep mixing up which ID goes after `ctx` in the Bedrock memory calls of the Anthropic Go SDK. Isn't it always the store ID, since every URL starts with it?**

It isn't. In the beta services `Memories` and `MemoryVersions` under `client.Beta.Bedrock.MemoryStores` in anthropic-sdk-go, the positional string depends on the method:

| Argument after `ctx` | Methods |
|---|---|
| `memoryStoreID` | `Memories.New`, `Memories.List`, `MemoryVersions.List` |
| `memoryID` | `Memories.Get`, `Memories.Update`, `Memories.Delete` |
| `memoryVersionID` | `MemoryVersions.Get`, `MemoryVersions.Redact` |

The positional argument matches the last ID in the URL path. Creating and listing take the store's ID, while methods that act on one memory or one version take that item's ID. All three are plain `string` values, so the Go compiler won't catch a swap.